**How to apply the engineering lessons from Carta Healthcare's Lighthouse**

Lighthouse uses Claude to abstract clinical registry data from patient records. These steps follow what Carta Healthcare's team described in Anthropic's April 8, 2026 article.

1. **Check what the model receives.** Hannah Glaser, Applied AI Applications Manager, advises starting with one question: are you giving the model what it needs to reason, or asking it to figure things out from whatever is available?

2. **Build the context pipeline.** For Carta Healthcare, the hard work was assembling the right documentation, the right timeframe and the right priority order at runtime. Matthew Mazzanti, Software Engineering Manager, puts it this way: "A perfectly written prompt with bad context gives bad answers. A straightforward prompt with the right context delivers the results you need."

3. **Supply case-specific boundaries.** Carta Healthcare's system incorporates patient-specific context at runtime so that Claude has a precise time boundary for every question. Its pre-procedure glucose prompt gives the procedure start time and requests the most recent glucose before it. A pre-procedure weight must likewise be documented before that start time, which rules out a weight recorded two days after the operation.

4. **Set up evaluation early.** Mazzanti's advice is: "Build your evaluation framework early, make it granular, and design it to isolate variables. Skip this, and you'll spend more time debugging than building." The aim is to trace underperformance to a specific prompt, a context issue or a retrieval gap, which an aggregate score leaves unexplained.

5. **Show experts the reasoning.** Lighthouse presents abstractors, the trained staff who turn records into registry data, with the supporting evidence and Claude's rationale for every extracted data point. They validate findings with their own clinical judgment, and the article credits this transparency with building their trust.